# Where to look: an operator's lookup guide for Claude Platform on AWS

Operating Claude Platform on AWS means knowing which system holds the answer to a routine question.

**"Which endpoint should this client call?"** Check the AWS region that the workspace is bound to. The hostname has the form `aws-external-anthropic.{region}.api.aws`, and the region also scopes AWS-side resources such as IAM, CloudTrail and billing.

**"Where does the model run?"** The region does not tell you. Look at the `inference_geo` value on the request (supported on Claude 4.6 and later models) or at the workspace's default geography.

**"Who can use this workspace?"** Read the AWS IAM policies that reference its ARN:

```text
arn:aws:aws-external-anthropic:us-west-2:123456789012:workspace/wrkspc_01AbCdEf23GhIj
```

Adding or removing users on an individual workspace is not available, so these policies are the control.

**"How do I change who belongs to the organization?"** Use AWS IAM. It takes the place of the Admin API for membership, and parts of the Admin API are not currently offered on the platform. Scripts written for a first-party organization should be checked call by call.

**"How much is Claude Code being used?"** Open the general usage view, where that usage appears, since it has no screen of its own. The Claude Code Analytics API is not currently available for pulling the figures.

**"Where is the Claude Code workspace?"** The Claude Code workspace with automatic rate limits is not currently available on Claude Platform on AWS.